Every tool in a city bus operator's dispatch assistant carries a prefix such as `route_` or `Depot_`, with mixed capitalization. The developer wants Claude to find tools by those text fragments and wonders whether the names need cleaning up first.

The regex variant of the Claude API's tool search tool suits this catalog. It is available on Claude 4.5 and later models and is declared in `tools`:

```json
{
  "type": "tool_search_tool_regex_20251119",
  "name": "tool_search_tool_regex"
}
```

With `tool_search_tool_regex_20251119`, a model such as `claude-opus-5-6` does not phrase its search as a sentence. It writes a Python `re.search()` pattern. Matching ignores case, so the pattern `depot` finds `Depot_status` and nothing has to be renamed for capitalization. A pattern can be at most 200 characters long. Searching in natural language belongs to the other variant, `tool_search_tool_bm25_20251119`.